**I set `max_wait_seconds` but nothing timed out**

I declared the wait tool for async tools on the Claude Messages API like this and expected the API to cut off the wait after ten minutes:

```json
{ "type": "wait_20261101", "name": "wait", "max_wait_seconds": 600 }
```

It never did. What am I missing?

The API doesn't enforce that number. It tells Claude the value of `max_wait_seconds`, and applying the limit is your application's job. During a wait, the API keeps no connection open and measures no timeout: your code is simply holding Claude's `wait` call unanswered. Run your own timer and answer the call within the limit that you declared. The optional `timeout_seconds` input that Claude may set on one wait call is similar, because the API doesn't act on it either. Async tools work on Claude Opus 4.8 and newer models.